Upgrading from 0.1 to 0.2 can break Rust code that calls the Claude API, even though only the minor version moved. The reason is the beta status of Anthropic's official Rust SDK, the `anthropic` crate, which allows interface changes in minor releases. When code stops matching after such an upgrade, look at the installed crate itself. Its source sits below `~/.cargo/registry/src/`, with a listing of all methods in `api.md` and whole working programs in `examples/`.